The `mcp-tunnels-2026-06-22` beta header belonged to the new management API for MCP tunnels, a research preview feature. On June 22, 2026, that API moved from `/v1/organizations/tunnels` on the Admin API to `/v1/tunnels` on the Claude API. The new surface used the WIF scope `workspace:manage_tunnels` together with this header:

```
anthropic-beta: mcp-tunnels-2026-06-22
```

The Admin API path stayed available during a migration window.